A payroll software team's monitor sees a security sign-off whose timestamp matches the log, yet its state now reads `review_due`. The monitor waits for a new event to arrive before opening a ticket.

It should not wait. In the Compliance API's daily Security posture check, this is row 5 of the decision table. The newest stored activity is `attested`, `changed`, or `renewed`, the entry's `attested_at` equals the activity's `created_at`, and `state` is `review_due`, `check_passing`, or `setting_changed`. The verdict is Expected, and the attestation is not in effect.

The monitor acts once on each new state, without waiting for an Activity Feed activity. It should remember which states it has acted on so that it opens no repeat tickets. A return to `in_force` resets this, so a later `review_due` calls for action again.